`repository_id`, `repository_owner_id`, `ref` and `event_name` are GitHub Actions token claims that tie a Claude API Workload Identity Federation rule to one workload: the repository, its owner, the branch, and the event that started the run. An environment can identify the workload as well. ID-valued claims are the better choice over names, since a name becomes reusable after a rename or deletion. In Anthropic's Terraform provider they go in the `match` of `anthropic_federation_rule`:

```hcl
match = {
  claims = {
    repository_id       = var.github_repository_id
    repository_owner_id = var.github_repository_owner_id
    ref                 = "refs/heads/main"
    event_name          = "push"
  }
}
```